**Which pieces of a custom tool loop are mine to write?**

*I'm porting a streaming example for Claude Managed Agents to our TypeScript service. The compiler can't find `callTool` or `approvedByUser`. Which import am I missing from `@anthropic-ai/sdk`?*

No import is missing, because you write both functions yourself. A hand-written event loop for custom tools (tools that your client executes) needs one function that runs the tool and one that gets an approval decision. `callTool(name, input)` and `approvedByUser(name, input)` are example names for them. Each receives `event.name` and `event.input` from the `agent.custom_tool_use` event:

```typescript
const approved = await approvedByUser(event.name, event.input);
const text = await callTool(event.name, event.input);
```

Call `approvedByUser` when `event.evaluated_permission` is `"ask"`. Call `callTool` when the permission is `"allow"`, or after an `"ask"` call has been approved.